**After `stop_reason: "refusal"`, can I keep using the same SDK thread helper object and simply reword my prompt?**

Usually, yes. The Claude SDK helper for message threads (beta) returns the refusal response to you as normal, then takes back the messages you passed to that call. Your next turn goes out as a new create request built on the conversation from before the refused turn, so a rephrased message takes the place of the original. The helper starts over because the API might already hold the refused turn, and a continue request can't remove it.

The handling is identical if you stop reading a stream once it shows `stop_reason: "refusal"`. One exception to rewording: if a message staged with `thread.append(...)` or given at creation caused the refusal, start a new thread from the params without it.